**I want a dated snapshot of our Access Transparency transparency log that lives on our side, not Anthropic's. What should I be storing?**

Store checkpoints, the signed statements that commit to every entry in the log (currently in beta). With Anthropic's verifier, `axt-verify --save FILE` writes the checkpoint a run verified, verbatim. Copy that file to storage you control, daily for example.

```bash
axt-verify --org 25f6429a-3293-49bf-afed-cb312911554b \
  --state /var/lib/axt-verify/25f6429a-3293-49bf-afed-cb312911554b.state \
  --save today.checkpoint \
  run
```

On any later run, hand the archived file back with `--from FILE`. The log then has to prove that it still extends that checkpoint, and verification fails if it cannot. One exception applies: when the key that signed your archive has since rotated out, pass the file with `--from-trusted` in place of `--from`.